HTTP 409 responses to a change of a Claude Tag Bundle credential have three specific codes: `credential_already_exists`, `credential_host_in_use` and `slack_channel_set_up_settings_conflict`. HTTP 403 responses have five: `api_key_scope_missing`, `claude_tag_writes_not_enabled`, `compliance_configuration_restricted`, `organization_level_scoped_api_key_required` and `remote_sessions_not_enabled`. Error-handling code reads the value from `error.details.error_code` in the response body. The endpoint behind these codes is Update Bundle Credential in the beta Claude API, and general HTTP errors may occur there as well.